Six months into automating everything she could, a recruiting manager notices that results have become inconsistent. Two of her team's skills, the pieces they built for Claude Cowork, seem to give opposite directions, and one has grown so long that nobody remembers its contents. Kate Hostetler, Senior Product Marketing Manager at Miro, named this pattern in Anthropic's Q&A on Claude Cowork. She called it overbuilding, one of two extremes that teams get wrong. It is tempting to pile on skills and automations, she said, but the trap is not maintaining them. The symptoms she listed match the recruiter's: skills that contradict each other, and skills so long or detailed "you don't actually know what's in them." In Hostetler's view, "That clutter makes Claude less reliable, not more." Her preferred approach keeps each piece clean and simple.